Priya has just joined a small team that builds video tools in C++ on Linux. Her backlog lists a dozen Zoom features, and she fears each one means learning a new way of working with the library. A colleague points her to the Zoom plugin in Anthropic's knowledge-work-plugins GitHub repository, found under partner-built/zoom-plugin. It is a Claude plugin for planning, building and debugging Zoom integrations.

Its Video SDK Linux guide on the SDK architecture pattern says that any Zoom Video SDK feature can be implemented with one three-step pattern, because the SDK follows a consistent architecture across all features:

```
1. Get Singleton/Helper → 2. Implement Delegate → 3. Subscribe & Use
```

Priya first obtains the main SDK object or a feature helper, then writes a delegate class that receives callbacks, and finally subscribes and uses the feature.